Priya maintains a Claude Code plugin for her team's database chores and checks its behavior with `claude plugin eval`, the shell command that runs a plugin against test cases and scores the results. After a change, she sees a message about calls being approved, although she granted nothing new.

The message reads "a plugin's permission hook approved calls" or "tried to allow calls". In both wordings, the hook it refers to is a mod. Each eval run has its own permission check for tool calls, and the mod answered `allow` for calls that this check didn't allow.

The fix belongs in the mod's code. Priya opens the mod's `tool.check` handler, corrects it so that it stops allowing those calls, and runs the suite again:

```bash
claude plugin eval .
```